**Questions and Answers: The Mobbin Connector for Claude**

*What does the Mobbin connector do?*
It connects Mobbin with Claude. The purpose given in its Claude marketplace listing is to let users better research and explore ideas in UI (user interface) and UX (user experience) design.

*What is Mobbin itself?*
Mobbin is a platform where people find UI and UX design references. The marketplace listing describes it as the industry standard for such references.

*Is Mobbin limited to mobile design?*
No. Mobile apps are one of three product types that its references cover. The other two are web apps and websites.

*How many tools does the connector give Claude, and what are they called?*
There are three, and each name begins with `search_`:

- `search_flows`
- `search_screens`
- `search_sections`

*Where is the connector listed?*
It appears in the Claude marketplace at https://claude.com/marketplace/plugins/mobbin-connector. The page is headed "Mobbin," carries the tagline "Find UI & UX design references," and offers an "Add to Claude" link that opens in a new tab.